Dele has just finished rewiring a café and needs to bill the owner. He has no template and no wish to lay out a document by hand after a long day on site.

He can describe the bill in a message and get a PDF from it. The PDF.net plugin for Claude, listed in the Claude marketplace, generates new PDFs from a prompt, meaning a written request in the chat. The listing gives invoices, contracts and proposals as examples of what it produces, and its tools include `generate_pdf_document`. Dele would add the plugin, then ask for an invoice with the customer, the work done and the amounts. The same route covers a proposal for his next job or a contract once it is agreed.